When a Claude for Government member belongs to several groups that are each mapped to a seat tier in their organization, a priority order among the groups affects which tier the member has. The same priority applies to group-level settings on the Config page. Tenant administrators control it by ordering the **Directory groups** list on the Identity and access page, which shows the groups synced from the identity provider over SCIM and how many members each has. Moving a group up or down can change such members' seat tiers with no wait for another directory sync.